While tidying up integrations, an engineering manager unlinked his company's GitHub organization and linked it again a few minutes later. He had Code Review set to cover every repository, and he assumed that relinking would restore this. The setting now shows as off.

The setting is All repositories in Code Review. Claude Code 2.1.319 (November 6, 2026) changed unlinking a GitHub organization so that it also turns off that organization's All repositories setting. It stays off after a relink until someone turns it back on.

Relinking is therefore only the first of two steps. Once the GitHub organization is linked again, he turns All repositories back on in Code Review. He adds that second step to the checklist his team follows when relinking.